Restoring a Claude Enterprise organization's customer-managed encryption key ends every effect that its unavailability had on the Plugins API. The fields `display_name`, `description`, `manifest_version`, `release_notes`, and `components` are no longer forced to `null`. The `400` errors `cmek_key_disabled` and `cmek_key_network_blocked` stop, and plugins in the library marketplace can be deleted again.